**Quick status check on Claude Managed Agents: release stage, header, platforms, and what happens to session data?**

Claude Managed Agents is in beta, and its beta header is `managed-agents-2026-04-01`. The beta is available on three platforms: the Claude API, Claude Platform on AWS, and Claude Models on Google Cloud (Anthropic managed). As for data, the feature is not eligible for ZDR (zero data retention), with a single exception for self-hosted Managed Agents under Legacy ZDR. Sessions are stateful resources, and their transcripts persist until you delete them, so removing a transcript is a step that you take yourself.